A household's filed tax figures and the constants that apply to them are requested for one and the same year: by default the most recent filed tax year, or whichever year the advisor named. Because the read is bounded in time, the subagent that performs it, `claude-for-financial-advisors:source-extract`, receives this window in its dispatch and not only the schema to fill. The rule appears in Step 3, the Prior-Year Tax Look-Back, of the `estate-and-tax-brief` skill in Anthropic's Claude for Financial Advisors plugin.